A compliance counsel at a regional bank set up her regulatory monitoring months ago, and now the bank has started a new line of business. She needs one more agency watched, but she does not want to sit through the full setup interview again or open a config file and edit YAML by hand.

The regulatory-legal plugin in Anthropic's claude-for-legal GitHub repository has a skill for exactly this: `/regulatory-legal:customize`. It offers guided customization of the regulatory practice profile, the settings that the cold-start interview first records. The skill changes one thing at a time, such as a watched regulator, a materiality threshold or a feed source. She types:

```
/regulatory-legal:customize
```

The skill then directs Claude to walk her through that single change, leaving the rest of the profile as it was.